**Questions to ask before moving a chat to server-held history**

Does the workload run through Message Batches? Does it rely on compaction, or on token counting against the stored conversation? Does it use context editing other than `clear_thinking_20251015` with `keep: "all"`, the one permitted exception? Has the organization enabled HIPAA readiness or Inference hooks? Each yes marks something unsupported by message threads, the Claude Messages API beta activated through the `thread` field and the `message-threads-2026-08-12` header.